**When another background session holds the conversation**

A stopped session's row in Claude Code's agent view won't open while a different background session has the same saved conversation, because a second process would write to the same transcript. Two remedies exist: switch to the background session that holds it, or stop that session and retry. The wording that identifies this case, as opposed to a terminal or `claude -p` run holding the conversation, is `already open in another running Claude session`.